A lag between editing users or groups in the Identity Provider and seeing the result in Claude or Claude Console can come from the provider's push schedule. SCIM, the directory sync option for Enterprise and Console organizations, adds and removes members based on Identity Provider assignments. One provider sends its SCIM updates only once every 40 minutes, so changes may not show up right away: Microsoft Entra.